Dmitri maintains an onboarding tool that prepares Slack channels for Claude at a consulting firm. His error handling looks only at the HTTP status, so two different 404 failures land in the same log line and he cannot tell what state the channel is in.

The beta Claude Tag endpoint Set Up Slack Channel (`POST /v1/organizations/claude_tag/slack_channels`) identifies its specific errors by a code in the response body, found at `error.details.error_code`. Reading that value separates cases that share a status. For example, `environment_not_found` and `slack_channel_set_up_environment_not_found` are both HTTP 404, yet the second says the request had already set the channel up.

Dmitri's handler should switch on `error.details.error_code` and still keep a fallback branch, because the endpoint can also return the Claude API's general HTTP errors, as any method can.